**Does Allowed workspace folders do anything for Code sessions regardless of OS? We run a mix of Windows, macOS, and Linux on Claude for Government.**

Two effects hold on every operating system once **Allowed workspace folders** is configured. First, Claude Desktop starts a Code session only in a folder the setting permits. Second, Claude's file reading and editing tools refuse files outside the permitted folders. That refusal has two exceptions: files that Claude Code keeps for the session, and reads of plugin files. Shell commands are a separate matter from the file tools. On Windows, where Code sessions have no operating-system-level sandbox, the setting does not confine what shell commands read or change.